A math-proof assistant builds each lemma on reasoning from earlier turns. A parking-permit helper from the same agency answers short unrelated questions and gains nothing from old reasoning. One developer maintains both and wants opposite treatment for them.

Thinking block clearing (`clear_thinking_20251015`) offers that choice. This context editing strategy manages `thinking` blocks from earlier assistant turns and overrides the model's default. Through its `keep` setting, the proof assistant can keep more blocks to maintain reasoning continuity, while the permit helper can clear more aggressively to save context space.

Turns and blocks are not one-to-one. A single assistant turn might hold several content blocks, as with tool use, and several thinking blocks, as with interleaved thinking. Kept blocks preserve the prompt cache, whereas clearing invalidates it at the point of clearing. The strategy is in beta on the Claude API and needs the header `context-management-2025-06-27`.